How much human approval a code change needs can be scaled to its risk, with the change itself deciding the approval tier instead of the identity of its author. Anthropic listed this practice as something attendees would learn in a session planned for November 18, 2026. That session is the webinar "How the Claude Code team does code review."